Someone watching a long agent run wants to hear how the work is going. Claude Sonnet 5 supplies regular, higher-quality updates to the user across the whole trace, so rules added to a prompt to extract those messages may no longer be needed. On the Claude API, it is worth testing Claude Sonnet 5 with that forced-summary scaffolding taken out, including instructions such as "After every 3 tool calls, summarize progress."